Beta status applies to the MCP connector, the Claude Platform feature that connects the Messages API to remote Model Context Protocol servers. The beta header listed for the feature is `mcp-client-2026-11-21`. Anthropic's basic Python SDK example sends a different value, shown here as the argument to `client.beta.messages.create`:

```python
betas=["mcp-client-2025-11-20"]
```

An older version of the connector, identified by `mcp-client-2025-04-04`, is deprecated.